**Span and trace in Claude request tracing**

A span, in OpenTelemetry tracing of Claude requests, is one timed step. It has four parts: a name, a kind, a status and a set of key-value attributes. A trace is the tree of spans that share a trace ID. The Claude SDK and the Claude API both emit spans, and both were in beta as of October 13, 2026, so the names and attributes on those spans can change between versions.